A research programmer automates data entry into an old desktop application and wants to decide for himself exactly when and how the agent's history gets condensed.

Anthropic's May 13, 2026 computer use guidance describes client-side compaction for this case, and also for models that don't support server-side compaction. Compaction means replacing a long conversation with a summary. He implements it in his own agent loop:

1. After each API call, check the total input token count in the response's usage field.
2. When that count crosses a threshold, for example 90% of the context window, send the conversation to a summarizer model with the compaction prompt as the system prompt.
3. Replace the message history with the summary plus a few recent screenshots.
4. Continue the agent loop.

The compaction prompt is the same one used server-side. Anthropic's sample asks for user instructions, errors and fixes, progress and the next step, among other sections.